**Why swapping one class for the other breaks the dark button**

An element that carries only the dark class gets four color variables and none of the rules that apply them. Padding, border, background and font all come from the base class. For the Claude button in Claude Platform OAuth (beta), dark styling consists solely of new values for `--claude-button-fill`, `--claude-button-fill-hover`, `--claude-button-text` and `--claude-button-border`. Both classes therefore appear together, while `claude-button` by itself gives the light button.

```html
<a class="claude-button claude-button-dark" href="/auth/claude">
  <!-- Claude logo SVG -->
  Link your Claude account
</a>
```